For an invoice-processing agent that gets one container per job, a developer wrote an entrypoint that parses four command-line flags and threads the IDs and a credential through to the worker.

Claude Managed Agents' self-hosted SDK worker makes that plumbing unnecessary. `EnvironmentWorker.handle_item()` services one already-claimed work item, and it needs no arguments in a per-session container. It takes the IDs from `ANTHROPIC_SESSION_ID`, `ANTHROPIC_WORK_ID` and `ANTHROPIC_ENVIRONMENT_ID`, and the per-session secret from `ANTHROPIC_WORK_SECRET`. In Python:

```python
async with AsyncAnthropic() as client:
    await EnvironmentWorker(client, workdir="/workspace").handle_item()
```

A real entrypoint should also wire SIGTERM and SIGINT to cancellation. To hand over the secret explicitly, use `work_secret=` in Python, `workSecret` in TypeScript or `WorkSecret` in Go. Running on the secret alone requires Python SDK 1.5.0, TypeScript SDK 0.125.0 or Go SDK 1.72.0 or later.